The crisis support banner in Claude, which points to helplines or a safety plan tool, won't appear again for about two hours after a person sees it. The resources stay available during that time. A helpline can always be found at claude.findahelpline.com, and a safety plan, a short personal plan for getting through moments with thoughts of suicide or self-harm, can always be made on Koko's website.